**What comes back when I fetch one thread? I want per-subagent usage and status.**

Both are on the thread object. A session thread in Claude Managed Agents (beta) is the event stream of one subagent within a multiagent session, and the GetThread operation retrieves a single one:

```
GET /v1/sessions/{session_id}/threads/{thread_id}
anthropic-beta: managed-agents-2026-04-01
```

The returned thread carries an `agent` snapshot, `status`, `parent_thread_id`, `stats` and `usage`. For your purpose, read `status` and `usage` from each thread you retrieve. Python and TypeScript developers call `client.beta.sessions.threads.retrieve`; the Go SDK names the same operation `client.Beta.Sessions.Threads.Get`.